**Q: Domain lookups in Prospector during List Mode: exact or fuzzy match, and which fields come back?**

Exact. For domains that are new to the workspace, the Common Room prospect skill's List Mode has Claude query `ProspectorCompany`, the object type for companies not yet in Common Room, with `groupWebsite` `eq` the domain. The skill steers away from `like` because that operator returns unrelated companies. The query requests seven fields: `description`, `employees`, `revenueRange`, `subIndustry`, `technologies`, `location` and `primaryWebsite`. List Mode is the skill's procedure for qualifying emails, LinkedIn URLs or domains that a seller pastes or attaches.